**How to set up the copilot-kit-ag-ui finance assistant**

The finance assistant at `managed-agents/copilot-kit-ag-ui` in the anthropics/claude-quickstarts repository is a chat app that connects a Claude Managed Agent, whose agent loop and container Anthropic hosts, to a CopilotKit chat interface. Setup takes five steps, done in this order.

1. **Check Node.** Run `node --version` and confirm that it reports 22 or newer.
2. **Check credentials.** Either set `ANTHROPIC_API_KEY` or have an `ant auth login` profile, where `ant` is the CLI that provisions the agent. The account needs the Managed Agents beta. The agent runs on `claude-fable-5`, which needs 30-day data retention on the org and is not available under zero data retention.
3. **Install.** Run `npm install` from the quickstart directory, which is an npm workspace root.
4. **Provision.** Run `ant apply --yes agents environments`. It reads the `environments/` and `agents/` directories, creates the cloud environment and the agent, and records their IDs in `claude-lock.json`. Running it again changes nothing until one of those files changes.
5. **Run.** Start the app with `npm run dev` and open http://localhost:5173.

The commands in sequence:

```sh
node --version
npm install
ant apply --yes agents environments
npm run dev
```

With the chat open, try a question such as "If I invest $500/month at a 7% annual return, what will I have in 20 years?" The server logs a Console trace URL for each session, so look for it in the server output after the conversation begins.